`requestDisplayMode` is a method of the `App` class in the MCP Apps SDK (`@modelcontextprotocol/ext-apps`). A view, meaning one rendered instance of an MCP App's UI in Claude, calls it to ask for another display mode. The SDK sends a `ui/request-display-mode` request, and the call resolves with the mode that Claude set. A refusal also resolves, so the view must compare the returned `mode` with the one it asked for. This TypeScript makes the comparison:

```ts
import { App } from "@modelcontextprotocol/ext-apps";

const app = new App(
  { name: "example-app", version: "1.0.0" },
  { availableDisplayModes: ["inline", "fullscreen"] }
);
const expandButton = document.querySelector<HTMLButtonElement>("#expand")!;

expandButton.addEventListener("click", async () => {
  const { mode } = await app.requestDisplayMode({ mode: "fullscreen" });
  console.log(mode === "fullscreen" ? "granted" : "refused");
});

await app.connect();
```